Iterating over an unordered collection can hand the model or grader different input on each run of an eval for a Claude application. Randomness with no seed, a stochastic simulator with no fixed seed and paths that depend on timestamps also move scores without any change to the system being tested. The remedy is to sort whatever is order-sensitive, pin the seeds, and run with the sampling parameters planned for production. Together these steps make up a deterministic setup.